**Q: Our bake-off ranked the newer Claude model below the old one, and spend went up. The prompt dates from the old model. Trust the ranking?**

Not yet. Newer Claude models follow legacy scaffolding more literally than older ones did, so a swap judged under a dated prompt can mis-rank the models and can even add cost. Your result fits that pattern.

Run `prompt-audit`, the procedure for reviewing a prompt's dated content, and then repeat the comparison. The audit is cheap, runs once and removes noise from every later comparison, so it belongs before any measurement you intend to keep. Check the request parameters against the current API at the same time.